Picking a credential type for a model gateway is only half the configuration on a self-hosted Claude Managed Agents server, because every type needs further settings. For tokens that expire quickly, provide `inference.credentials.assertion.url` and `inference.credentials.assertion.auth.type`, and select `oauth_exchange`. For Microsoft Entra ID tokens issued to the server's own Azure identity, provide `inference.credentials.azure.scope` and select `azure`. For a single long-lived key, provide `inference.credentials.env.var` and select `env`. The selection goes in `inference.credentials.supplier`, which applies with the `gateway` inference provider.